The two AWS routes to Claude differ on budgeting a task: Claude Platform on AWS, which Anthropic operates, has the capability in beta, while Amazon Bedrock lacks it. Microsoft Foundry, Vertex AI and the first-party Claude API offer it as a beta too. A request enables it with the beta header `task-budgets-2026-03-13`, and the feature goes by the name task budgets.